**My system prompt is just a string. Where am I supposed to put the cache setting when calling Claude?**

You restructure the parameter. For Claude's prompt caching to cover a system prompt, the `system` parameter must be a list containing a text block, and that block includes the `cache_control` field. In Python:

```python
if system:
    params["system"] = [
        {
            "type": "text",
            "text": system,
            "cache_control": {"type": "ephemeral"}
        }
    ]
```

The variable `system` is your original string, which becomes the block's `text` value, and `params` holds the request parameters. The first request writes the prompt to the cache, provided the content up to that marker reaches the minimum cacheable length. Later requests can read it only if the text is identical.